**Q:** How do I check that retained earnings carries over properly from one year to the next?

**A:** Test the roll-forward, which rebuilds the ending balance from the prior balance and the period's movements. The 3-statement-model skill, part of the model-builder plugin in Anthropic's anthropics/financial-services repository, includes this among its Balance Sheet quality checks, with RE standing for retained earnings:

```
Prior RE + Net Income - Dividends +/- Adjustments = Ending RE
```

Start with the prior period's retained earnings, add net income, subtract dividends, and add or subtract any adjustments. The result should equal ending retained earnings.